**Trace pieces that float free of their parent**

A Go service for fleet maintenance lets Claude look up vehicle records through a tool. In the trace viewer, the Claude request is detached from the service's own operations, and the database lookups made by the tool are detached from the tool call.

Both symptoms concern the nesting of spans, the OpenTelemetry records of single operations. For Anthropic SDK spans to sit under yours, make the SDK call from inside a span that your code started. Also review how the tracer provider, the object that creates spans and passes them to the exporter, was set up and registered.

Go adds one rule. The SDK's tool runner, which runs tool uses and emits a span for each, passes a `ctx` to the tool. Start any spans inside the tool from that `ctx`, so that they nest under the tool span.